**Q: Who decides whether a custom tool call may go ahead on a Bedrock Managed Agents agent, and where does my client see the verdict?**

The server decides. In the Anthropic Terraform provider's `anthropic_beta_bedrock_agent` resource, `tools.custom.permission_policy` is evaluated by the server for each call. Your client finds the decision in `evaluated_permission` on the call's `agent.custom_tool_use` event.

The policy has three optional nested attributes, `always_allow`, `always_ask` and `auto`, and it defaults to `always_allow`. To choose one explicitly:

```terraform
tools = [{
  custom = {
    name              = "orders_lookup"
    permission_policy = { always_ask = {} }
  }
}]
```

What the client does next depends on whether the decision is allow, ask or deny.